**My baseline eval from `/claude-api build-eval` works fine with just results and traces. If I need more files later, the report builder will complain, won't it?**

It won't. Missing change files produce no error; you get a report whose Harness Changes panel, the area showing what was edited between versions, is quietly empty.

Those files matter the moment a `v1/` variant directory is added, whether you create it by hand or `/claude-api hillclimb` does. From then on, each non-baseline directory should hold `change.md` (what changed and why), `change.patch` (a unified diff of the edited harness files), and a `<name>.before.<ext>` plus `<name>.<ext>` snapshot pair per edited file. It still needs `results.jsonl` and `traces/` as well. Check for these files yourself after adding a variant.